The old release's `mcp` lists and `CMA_MCP__ALLOWED_HOSTNAMES` are the first places to clear of grant-related hosts in a rollback of self-hosted Claude Managed Agents. Two groups are excluded: the host of each `wag` vault credential and the host of each authorization server, both part of workload authorization grants (beta). Another setting may list the same hosts and keep a server from starting. In that case, remove the hosts from it too, together with any entry that ends up empty.